**Q: Optional fields on `computer_20251124`, other than `enable_zoom`?**

There are six more. In Claude's beta Messages API (`POST /v1/messages`), the definition of the `computer_20251124` computer use tool accepts these optional fields in addition to the boolean `enable_zoom`, which governs the zoomed-in screenshot action:

- `allowed_callers`, an array of strings from a fixed set of four values
- `cache_control`, a `BetaCacheControlEphemeral` object or null
- `defer_loading`, a boolean
- `display_number`, a number or null
- `input_examples`, an array of maps
- `strict`, a boolean

You can leave out any or all of them. The fields that the definition can't do without are `type: "computer_20251124"`, `name: "computer"`, `display_height_px` and `display_width_px`.